# Which directories still list a user after a SCIM deletion

After a SCIM (directory provisioning) deletion that left a user's organization memberships in place, an administrator may want to know which directories are still holding that user. Anthropic's Compliance API answers on the `scim_user_deleted` activity from `GET /v1/compliance/activities`: identity provider connection IDs such as "idpc_01Ab..." appear in the array `retained_by_idp_connection_ids`, naming the connections whose SCIM directories still list the user. Expect entries only when `retained_by_another_directory` is `true`; otherwise the array has no items or is left out.